**An MCP server added in Claude Desktop is kept out of a Code session**

When a desktop extension or another MCP server added in Claude Desktop is absent from a Code session on the same computer, the session's MCP list says whether it has been kept out. Such exclusions became possible on 2026-11-10, when v5.1231.0 subjected these servers to administrator rules. The rules in question are the plugins-only setting, the deny list and the allow list for MCP in Claude Code managed settings.